The `AuthorizationToken` field of `anthropic.BetaManagedAgentsGitHubRepositoryResourceParams` holds the GitHub token for a repository mounted in a Claude Managed Agents session. It is set on the resource itself. The credential for the GitHub MCP server goes elsewhere: into a vault (a store of MCP server credentials) that the session attaches through `VaultIDs`. One Go `anthropic.BetaSessionNewParams` can carry both:

```go
VaultIDs: []string{vault.ID}, // vault with the GitHub MCP credential
Resources: []anthropic.BetaSessionNewParamsResourceUnion{{
    OfGitHubRepository: &anthropic.BetaManagedAgentsGitHubRepositoryResourceParams{
        URL:                "https://github.com/org/repo",
        MountPath:          anthropic.String("/workspace/repo"),
        AuthorizationToken: "ghp_your_github_token",
    },
}},
```